A greenhouse controller's dashboard runs on a scripting language with only a bare HTTP library. Its author wants daily plant-care notes from Claude Models on Google Cloud (Anthropic managed), the Claude API that Anthropic runs behind a Google Cloud project, and has to build each request by hand. What proves who the caller is?

A Google OAuth 2.0 access token does. Its scope is `https://www.googleapis.com/auth/cloud-platform`, and it goes on every request in this header:

```text
Authorization: Bearer <Google access token>
```

Leave out the `x-api-key` header used on the Claude API. On a machine with the gcloud CLI, this command prints a token from Application Default Credentials:

```bash
gcloud auth application-default print-access-token
```

These tokens are short-lived, so the dashboard should generate a new one when it needs one and not store it in a config file.